**`helm upgrade` for MCP Tunnels configuration changes**

Running `helm upgrade` with an updated values file applies config changes to a Kubernetes deployment of MCP Tunnels (private beta), including routes, replicas and NetworkPolicy settings. No Tunnels API token is required for this. The chart skips its setup Job on upgrades unless `api.token` is passed, so the command leaves it out:

```shell
helm upgrade mcp-tunnel \
oci://us-docker.pkg.dev/anthropic-public-registry/charts/mcp-tunnel \
--version 0.1.0 \
-n mcp-tunnel \
-f values.yaml
```